If a client's tracer provider and content mode go missing after a tracing override in the Anthropic Python SDK, check how the override dict was built. A dict holding only the new key becomes the complete `open_telemetry` option of the copied client, because `client.with_options()` replaces that option instead of merging it. Spreading `client.open_telemetry` first keeps the earlier OpenTelemetry settings.

```python
from anthropic import Anthropic
from opentelemetry.sdk.trace import TracerProvider

client = Anthropic(
    open_telemetry={"tracer_provider": TracerProvider(), "traces": {"content_mode": "content"}}
)

# Loses tracer_provider and traces
bare = client.with_options(open_telemetry={"conversation_id": "conv_42"})

# Keeps them
kept = client.with_options(
    open_telemetry={**client.open_telemetry, "conversation_id": "conv_42"}
)
```